Priya runs IT for a logistics firm. She assigned forty dispatchers to Claude through Okta and the seats were created, yet several dispatchers sign in successfully and never reach them.

The likely cause is an Okta SSO/SCIM email mismatch, which can affect Claude Enterprise plans and Console organizations using SCIM provisioning. Claude uses email as the primary identifier to match a single sign-on (SSO) login to a provisioned seat, and it requires an exact string match.

Okta configures the two sides independently. SCIM provisioning, which sets up the seats, is mapped under Provisioning → To App. SAML or OIDC SSO, which handles logins, is configured under Sign On. Each tab can pull email from a different user profile field. Priya should open both tabs of her Claude app in Okta and check whether they send the same field, because two different strings will not match the same seat.